**Running and testing `/territory-review`**

`/territory-review` runs a skill named territory-review that was saved from a Claude chat; a skill is a saved set of instructions for one task, started by typing / and its name. Test it once before depending on it. Open a new chat in the project, type the command, name the same quarter as the original deck, and compare the two decks. Next quarter, type `/territory-review` in the project and name the new quarter.